# The life of a customer-managed key, from attachment to revocation

A customer-managed encryption key (CMEK) on Claude Platform passes through several stages, and each has a data retention rule attached to it.

## At attachment

For an organization on legacy zero data retention (Legacy ZDR), where Anthropic doesn't store prompts or responses, three actions belong to the attach step of CMEK setup:

1. Switch the workspace to Standard data retention (30 days).
2. Attach the key.
3. Accept the data retention terms.

## While the key is attached

Retention is now fixed for that workspace and can't be turned off. In a workspace that uses Enterprise Frontier Safeguards (EFS), a beta form of zero data retention, the key has a specific job. Anthropic uses it to encrypt the workspace's Sealed Safety Data before that data is written to the customer's own bucket.

Anthropic may also preserve specific records under its own encryption in three narrow cases, covering legal requirements, exigent risk of serious harm, and violations of Section D.4 of its Commercial Terms of Service or equivalent terms. Each such preservation appears in the Compliance API Activity Feed as an event with a reason code that conveys its purpose.

## When you want a workspace without retention again

The existing workspace offers no route back. Create a new workspace, then move your traffic to it.

## After revocation

Revoking the key does not make safety screening metadata unreadable, because that metadata is retained under Anthropic-managed encryption and not under your key. It consists of records derived from Anthropic's automated safety scans, for example pattern identifiers and match indicators. Conversation content is not part of it.